# Worked example: from sign-in to VS Code with Claude Code 2.1.330

A developer named Priya joins an organization that is managed in Anthropic's Enterprise Admin Console. She uses version 2.1.330 of Claude Code, Anthropic's agentic coding tool, the release that added sign-in to such organizations.

She begins in the terminal:

```bash
claude auth login
```

The claude.ai link that appears is much shorter than in earlier releases, an improvement that also applies to `/login` and `claude setup-token`. Suppose the short link shows an error. Priya then asks for the full one:

```bash
CLAUDE_CODE_FULL_SIGN_IN_LINK=1 claude auth login
```

The same variable serves a script that reads values out of the link. After she has signed in, Claude Code applies her organization's settings and uses its cloud provider or gateway.

Priya moves to the VS Code extension. Wanting to try a second approach, she types `/fork`, and the conversation is forked after its last reply. With `/workflows` she opens the agent map showing running workflows.

Three extension settings, all new in this release, let her adjust the interface. She turns `claudeCode.escapeStopsClaude` off, and Escape no longer stops Claude. Through `claudeCode.pinPrompt` she lets her own message scroll away rather than remain pinned. Finally, `claudeCode.contextUsageThreshold` determines when the context indicator shows.